**Briefing: the LSEG plugin for Claude**

The LSEG plugin appears in the Claude plugin marketplace. Its purpose is to give financial professionals direct access to LSEG's market data and analytics without leaving Claude. The listing names five headline tasks: pricing bonds, analyzing yield curves, evaluating FX (foreign exchange) carry trades, valuing options and building macro dashboards.

*Intended users.* The plugin is designed for analysts, portfolio managers, traders and strategists, with one condition attached: they hold active LSEG data entitlements.

*Division of labor.* The listing describes the arrangement in one sentence: "Claude handles the orchestration; LSEG provides the institutional-grade content." It gives four sample uses:

- building DCF (discounted cash flow) models with live yield curves
- drafting morning notes with real-time news
- rebalancing portfolios with current cross-asset pricing
- analysing deals with actual financing economics

*Organization.* Eight named workflows are sorted into three areas.

| Area | Workflows |
|---|---|
| Fixed Income & Rates | Bond Relative Value, Swap Curve Strategy, Bond Futures Basis, Portfolio Review |
| FX & Macro | FX Carry Trade, Macro & Rates Dashboard |
| Equities & Derivatives | Equity Research, Option Volatility |

Fixed Income & Rates is the largest group, with four of the eight workflows, while the other two areas contain two each.